# Timeline of one matter: `acme-msa-2026`

This timeline follows an example matter through the `matter-workspace` skill of the corporate-legal plugin in Anthropic's claude-for-legal repository. The slug `acme-msa-2026` is the matter's identifier and folder name.

**Opening.** The intake interview captures what the user declares. No conflicts check is run, because the skill treats conflicts as the practitioner's or firm's job. The matter's `history.md`, an append-only event log, is seeded with a dated "Matter opened" entry. It notes that intake was completed, gives the slug and the active status, and keeps any initial context worth preserving beyond `matter.md`.

**Starting work.** The user runs:

```
/corporate-legal:matter-workspace switch acme-msa-2026
```

Claude is instructed to verify that `matters/acme-msa-2026/matter.md` exists; had it been absent, Claude would offer the `new` subcommand for that slug. The `Active matter:` line in the practice-level CLAUDE.md is edited to `Active matter: acme-msa-2026`. Claude then displays the `matter.md` summary so the user can confirm that this is the right matter.

**During the matter.** Entries accumulate in `history.md` with the most recent at the top.

**Closing.** The user runs:

```
/corporate-legal:matter-workspace close acme-msa-2026
```

Once the folder's existence is confirmed, a "Closed" entry bearing today's date is appended to `history.md`, and `matters/acme-msa-2026/` moves to `matters/_archived/acme-msa-2026/`. If this matter is still the active one at that point, `Active matter:` is set to `none — practice-level context only`.

**Afterwards.** The files still exist, since closing archives a matter and does not delete it. The skill does not enforce retention, and retention policy is outside its scope.